The sender of a message to a Claude Managed Agents session on Amazon Bedrock is visible in the example response of the Send Events endpoint (beta). There, the `user.message` event is attributed to an AWS IAM role. The role is given by an `arn` such as `arn:aws:iam::111122223333:role/ExampleRole` and a `role_id` such as `AROAEXAMPLEID`, and it is labeled `"type": "role_actor"`. These three fields are grouped in the event's `sent_by` object.